**Anatomy of an `ant` command line**

`ant <resource>[:<subresource>] <action> [flags]` is the template behind every command of `ant`, the CLI for the Claude API. The resource comes first, then the action to perform on it, then any flags. A colon joins a nested resource to its parent.

```bash
ant models list
ant messages create --model claude-opus-5-6 --max-tokens 1024 ...
```

In the first line, `models` is the resource and `list` is the action. `ant --help` prints the full list of resources, and `--help` after a subcommand prints that subcommand's flags.